**Q: Total beginner question: what can I feed Claude Mythos 5, what comes back, and how much is "1M tokens" in terms I can picture?**

Claude Mythos 5 takes text and images as input and produces text as output. Its context window is 1M tokens. How much text that represents depends on the tokenizer, the component that splits text into tokens. On the current tokenizer, which arrived with Claude Opus 4.7, 1M tokens holds roughly 555k words, or about 2.5M Unicode characters. You may come across a figure of about 750k words per 1M tokens; that applies to models before Claude Opus 4.7, so use 555k when sizing input for Mythos 5. Bear in mind that this model is available only to organizations verified through Anthropic's verification programs.